Showing an agent a number that keeps growing, without breaking prompt caching, comes down to appending and never editing. Before each Claude API request, starting with the very first, the loop writes the current count of whole seconds at the end of the most recent `user` message. Older counts stay where they were written, so the conversation prefix still matches what was cached, and the system prompt is left alone. The result is the elapsed-time clock that Anthropic tested on Claude Opus 5.5, and it looks like this:

```
[elapsed 252s]
```